**How to add an app to a provisioned Cardputer-Adv**

These steps follow the cardputer-buddy skill from the cwc-makers plugin in Anthropic's claude-plugins-official repository. They apply once the m5-onboard skill has provisioned the M5Stack Cardputer-Adv, and they do not require re-flashing it.

1. **Open the local `build-with-claude` clone.** The skill directs Claude to do its work there. The clone's `buddy/` directory holds the MicroPython payload, the same code that m5-onboard installed onto `/flash/` on the device.

2. **Read the smallest example.** The recommended model for a new app is `buddy/device/apps/hello_cardputer.py`. It is the smallest example of three things: keyboard polling, font conventions and exit conventions.

3. **Put the new file in `buddy/device/apps/`.** It needs to be a `.py` file, because the launcher, `main.py`, builds its menu from the `.py` files that it finds in `/flash/apps/`.

4. **Find the port.** Use whatever `detect.py` reported the last time it ran. Example values are `/dev/cu.usbmodem1101`, `/dev/ttyACM0` and `COM3`.

5. **Push the bundle.** Replace `<PORT>` with that value and run:

```bash
python3 onboard/scripts/install_apps.py --port <PORT> --src buddy
```

With the port `/dev/ttyACM0`, for instance, the command reads:

```bash
python3 onboard/scripts/install_apps.py --port /dev/ttyACM0 --src buddy
```

6. **Boot the device again.** The scan of `/flash/apps/` happens at boot, so the new app appears as a menu entry on the next boot after the push.